**MCP tool results only ever contain text, so my Ruby code can treat every item that way, can't it?**

That assumption is out of date. Anthropic Ruby SDK 2.23.0, released on 2026-12-18, added images in MCP (Model Context Protocol) tool results. To use the feature, send the `mcp-client-2026-11-21` beta header in place of earlier MCP beta headers.

In the SDK's beta types, the items of `mcp_tool_result` content became text or image blocks. Code that assumes text needs to check each item's type before reading it, because an item may be an image block. Look for any loop over `mcp_tool_result` content when you move to 2.23.0.